A call to Ravi's payroll server fails. He isn't sure whether to study the HTTP exchange or the JSON-RPC message, so he has been adding log lines at both levels.

The MCP Inspector already splits that work across two monitoring tabs. MCP's modern era, the 2026-07-28 revision, standardizes a set of `Mcp-*` HTTP headers and introduces a richer JSON-RPC error taxonomy (SEP-2243 and SEP-2575).

The **Network** tab is the HTTP view. It highlights mirrored `Mcp-*` headers and decodes sentinel values. The **Protocol** tab is the JSON-RPC view, where each spec error renders distinctly rather than as a generic failure.

One failure can be read in both places. A version rejection appears in the Network tab as a 400 Bad Request. The Protocol tab shows it as `-32022` UnsupportedProtocolVersion, along with the versions that the server does support.